# Decision guide: loose or strict instructions in an Agent Skill

An Agent Skill is a set of instructions, written in a `SKILL.md` file, that an agent loads when the skill activates. Its parts do not all need to be equally prescriptive. The rule is to match how specific an instruction is to how fragile the task is. Most skills contain both flexible and strict parts, so make this decision separately for each part.

**Choose freedom when** several approaches are valid and the task tolerates variation. A code review skill fits this case. It can name what to look for and leave the exact steps to the agent:

```markdown
## Code review process

1. Check all database queries for SQL injection (use parameterized queries)
2. Verify authentication checks on every endpoint
3. Look for race conditions in concurrent code paths
4. Confirm error messages don't leak internal details
```

In flexible parts like this one, giving the reason for an instruction can work better than a rigid directive. An agent that knows the purpose makes better decisions when the right move depends on context.

**Choose prescription when** any one of these holds:

- The operation is fragile.
- Consistency matters.
- A specific sequence must be followed.

A database migration is a typical example. The skill supplies the exact command and forbids changes to it:

````markdown
## Database migration

Run exactly this sequence:

```bash
python scripts/migrate.py --verify --backup
```

Do not modify the command or add additional flags.
````

A single skill could hold both of these passages, with the review guidance left open and the migration step locked down.